Anthropic's article "Building agents: When to fold subagents into your main agent loop," published October 22, 2026, reported two customer experiences with multi-agent designs. One company found that the dozen specialist subagents inside its customer-facing agent made a consistent on-brand experience difficult to maintain and added latency that hurt the user experience. In the second example, a customer evaluated its multi-agent harness against a single agent loop and saw a roughly 2x faster runtime with the single loop.